Refunding a customer only because they are upset counts as a failure in the customer-support breakout, an exercise in Anthropic's agent-sdk-workshop repository. What the exercise looks for is a support agent that checks the customer's record, spots the past-due status, and explains why the charges appeared. This contrast between a blind refund and an informed explanation plays out on the "duplicate charge" billing complaint, ticket T-1050.